Growth has outpaced the plan at a home insurance claims startup that uses the Claude API to draft adjuster summaries. The team has been holding work back until the quiet hours of the night just to fit under its ceilings, and adjusters now wait until morning for drafts.

The team does not have to treat its current ceilings as final. An organization whose Claude API limits are too low for its workload can request higher limits. Those limits come from its usage tier, the level assigned automatically, and include a spend limit (maximum monthly cost) and rate limits (maximum requests and tokens per minute).

A sensible first step is to identify which limit is tight by comparing the workload with `https://platform.claude.com/spending/rate-limits` and `https://platform.claude.com/spending/spend-limits`. The Rate limits documentation at `https://platform.claude.com/docs/en/api/rate-limits` covers requesting higher limits, along with usage tiers.